The location tool in Claude on iOS lets Claude use the device's location to make contextual suggestions for nearby places and services. A request like "Find good restaurants near me that are open now" leads Claude to ask for location access if it hasn't already been granted, and then to offer relevant suggestions based on where the user is. Members of Team or Enterprise plans can't access the location tool at this time.